Dana writes a client for a Model Context Protocol (MCP) server that runs long jobs in the background. She fetches a job's output with `tasks/result`, but sometimes the reply is a question for the user, and her code displays it as the answer.

Multi Round-Trip Requests (MCP proposal SEP-2322, Final, created 2026-02-03) gives her a field to branch on: `resultType`. In its persistent, Tasks-based workflow, a finished task answers with `"complete"`, along with `isError`, a `content` array and `_meta` naming the related task:

```json
{
  "id": 6,
  "jsonrpc": "2.0",
  "result": {
    "resultType": "complete",
    "isError": false,
    "content": [
      { "type": "text", "text": "Echo: Hello World!" }
    ],
    "_meta": {
      "io.modelcontextprotocol/related-task": {
        "taskId": "echo_dc792e24-01b5-4c0a-abcb-0559848ca3c5"
      }
    }
  }
}
```

When the server still needs something, `resultType` is `"input_required"` and the result carries `inputRequests`. The proposal records the design as accepted, so Dana confirms the details in the current MCP specification.